**Name matches a known brand**, **Name may be confused with an existing listing**, and **Publisher name may be confused with another** are findings that hold a plugin for a reviewer in the Claude plugin directory. They are raised when the plugin's name, `displayName`, or `author.name` in `plugin.json` could be mistaken for an existing plugin, publisher, connector, or well-known brand that isn't the submitter's. The third title is the one used for `author.name`. A hold isn't a rejection.